**Once I have the Claude Code Setup plugin, how do I get it to give me recommendations? What do I type?**

You ask Claude in plain language. The README of the Claude Code Setup plugin shows three example requests:

```
"recommend automations for this project"
"help me set up Claude Code"
"what hooks should I use?"
```

The first two are broad, while the third asks about hooks, which are automatic actions such as auto-format, auto-lint or blocking sensitive files. Claude uses the plugin's skill to scan the codebase and recommend tailored Claude Code automations. Its categories are MCP servers, skills, hooks, subagents and slash commands. The skill only analyzes the code and leaves your files unmodified.